A market analyst at an aerospace parts supplier has been told to look past individual bids. His manager wants a view of what federal buyers forecast, what transactions are on record, which agencies matter, and how the big defense programs fit in.

GovTribe, listed in the Claude marketplace for searching government procurement and spending data, has tools beyond contracts and grants that match this brief. There are four:

```
Search_Federal_Forecasts
Search_Federal_Transactions
Search_Federal_Agencies
Search_Major_Defense_Programs
```

The first three carry the `Search_Federal_` prefix and name forecasts, transactions and agencies. The fourth, `Search_Major_Defense_Programs`, is the one tool in GovTribe's list with defense in its name. GovTribe's listing also says that users can track agency spending patterns, which is the kind of overview the manager asked for. The analyst starts by selecting "Add to Claude" on the GovTribe marketplace page.